**Q: I assumed the last earnings call transcript was an optional extra in S&P Global's single-company earnings preview, something Claude can skip when it's short on time. Right?**

No. In the earnings-preview-single skill of the S&P Global plugin (anthropics/financial-services repository), Phase 2, Earnings Transcript Analysis, is marked mandatory and must be completed before any writing of the report. It takes two calls. Claude first calls `get_latest_earnings_from_identifiers`, which gives the `key_dev_id` of the most recent completed earnings call. Claude then passes that identifier to `get_transcript_from_key_dev_id` to retrieve the transcript of that call. The skill requires all research phases, 1 through 5, to be finished before any part of the report is written.